Required fixes are kept apart from suggestions in the summary format used for notebook and script reviews in the Claude Cookbooks repository, anthropics/claude-cookbooks. Critical issues that must be fixed go under ❌, suggestions for improvement go under ⚠️, and what looks good goes under ✅. Claude is asked for a clear summary with these three categories by the repository's `notebook-review` command.